Knowing that a Model Context Protocol (MCP) specification revision is Current does not tell an implementer whether a particular message or field inside it is being retired. Draft, Current and Final, as the MCP versioning guide defines them, measure how editorially mature an entire revision is. The per-feature question is answered by a separate state model, in which each feature is Active, Deprecated or Removed. That model comes from SEP-2596, the Specification Feature Lifecycle and Deprecation Policy, a Process SEP created 2026-04-17 that has reached Final status.